**Claude Platform on AWS from TypeScript: do I use the Bedrock package?**

No, Claude Platform on AWS has its own package in the Anthropic TypeScript SDK family:

```bash
npm install @anthropic-ai/aws-sdk
```

It supplies the `AnthropicAws` client, which is available in beta. Give the client your workspace ID in one of two ways: pass `workspaceId` to the `AnthropicAws` constructor, or set the `ANTHROPIC_AWS_WORKSPACE_ID` environment variable. The environment variable keeps the ID out of your source code, while the constructor option sets it explicitly where the client is created. The Bedrock package, `@anthropic-ai/bedrock-sdk`, serves Amazon Bedrock and provides two other clients, `AnthropicBedrockMantle` and `AnthropicBedrock`.